**Putting a commit summary into a Google Doc without an API**

Suppose you want a project update, drafted from recent commits, to end up in a Google Doc, and you'd rather not set up an API. Claude can do this the way a person would: it loads the document in a browser tab, places the cursor in the editor, and types. Because the browser's login state is shared, documents on an account you're already signed into are reachable. The feature behind this is Claude Code's Chrome integration, started with `claude --chrome`. It works on Pro, Max, Ultra, Team, and Enterprise plans, and it isn't supported with API key authentication, third-party providers, or WSL.